# AI Fluency for pK-12 Train the Trainer: Questions from New Facilitators

These answers concern AI Fluency for pK-12 Train the Trainer, the Claude Academy course whose kit helps educators run an AI fluency session for colleagues.

**I have the workshop deck but cannot find the facilitator guide. Where is it?**
Look inside the deck. The guide is built in as speaker notes, which you can toggle on.

**What will I see once the notes are on?**
They contain slide-by-slide talking points and timing.

**How long is the first lesson, and what does it cover?**
Allow about 5 minutes. The introduction sets you up to facilitate by covering three topics: the link between this kit and the main course, AI Fluency for pK-12 Educators; the case for putting educator voice at the center of AI decisions; and the contents of the kit and how to use them in your own session.

**A colleague asks why teachers should have a say in AI decisions. What is the course's reasoning?**
Educators are closest to the impact, and the relational, human work at the heart of teaching is something no algorithm can replicate. The matter is also pressing: AI is reshaping education now, and classrooms will be shaped for years by what is decided today. For those reasons, educators have to be in the room when the decisions get made.

**Who owns the course, and how is it licensed?**
Anthropic and the American Federation of Teachers hold the 2026 copyright. The license is CC BY-NC-SA 4.0.